With a holiday break coming up, the two developers behind a crossword-hint app built on Claude worry that Anthropic might send something for review while nobody is looking. Their current plan is a sticky note on a monitor.

What Anthropic sends is called a Safety Case, and the organization has 7 calendar days to notice it, investigate, and respond. Because the count is in calendar days, time off uses up that window.

The Safety Cases API fits this job. It is a beta part of the Compliance API on Claude Platform, and it works over HTTP, so the team's own tools can do three things: find each new Safety Case, read its flagged messages, and send the team's response. A scheduled job that regularly lists `/v1/compliance/review/cases` replaces the sticky note. The Compliance API has to be turned on first, and every request carries the `anthropic-version` header.